A plant nursery's online shop needs product descriptions for hundreds of seedlings. The shop's Python developer has AWS credentials in his environment and has started hand-building signed HTTP requests to get Claude to write them.

The Python SDK has a client made for Claude in Amazon Bedrock. After `pip install -U "anthropic[bedrock]"`, `AnthropicBedrockMantle` calls the Messages API on the `bedrock-mantle` endpoint:

```python
from anthropic import AnthropicBedrockMantle

client = AnthropicBedrockMantle(aws_region="us-east-1")

message = client.messages.create(
    model="anthropic.claude-opus-5-5",
    max_tokens=1024,
    messages=[{"role": "user", "content": "Describe a lavender seedling."}],
)

print(next(block.text for block in message.content if block.type == "text"))
```

No credentials are passed here, so the client uses `AWS_BEARER_TOKEN_BEDROCK` if it is set and its AWS credential chain otherwise. The account needs Bedrock model access enabled for the model.